A DevOps engineer runs a multi-agent audit from a script with `claude -p`. When his usage limit hits, agents fail, although a colleague's run in her terminal waited and finished.

Both are Claude Code dynamic workflows, scripts that orchestrate many subagents, and only certain sessions pause at a usage limit. The session must be signed in with a claude.ai subscription without usage-based billing. It must also be either an interactive terminal session (v2.1.271 or later) or a local session you started in the Desktop Code tab (v2.1.319 or later). Otherwise the affected agent fails.

Non-interactive mode with `claude -p` or the Agent SDK never pauses, and neither do background sessions, Remote Control sessions, or agent team teammate sessions. He can run the audit interactively next time, or ask Claude to relaunch the workflow after the reset.